Old revisions have piled up behind a slide-deck generator, and a developer writes a pruning job to remove the outdated ones while keeping the newest. He gives the job's AWS role a delete permission, yet each removal is refused.

On Claude Platform on AWS, both adding and removing a skill version require the IAM action `aws-external-anthropic:UpdateSkill`:

```text
POST   /v1/skills/{id}/versions            UpdateSkill
DELETE /v1/skills/{id}/versions/{version}  UpdateSkill
```

`DeleteSkill` authorizes `DELETE /v1/skills/{id}`, the route for the skill itself, and `CreateSkill` authorizes `POST /v1/skills`. Neither covers the version routes. The pruning job should hold `UpdateSkill` in place of `DeleteSkill`. Because a single action covers both version routes, the role that can delete a version can also create one.